Skill and plugin security scanning is one of the capabilities that a custom role can grant or restrict on a Claude Enterprise plan. It gives members the ability to run a scan on skills and plugins when they are uploaded, with the aim of catching possible security concerns. Like other capabilities, it must be enabled at the organization level before a custom role can grant it.